To save space, Dmitri planned to drop unfamiliar fields from each conversation record before writing it to his game studio's database, and to read records back in whatever order the database returned them.

Both ideas break the contract of a Claude Agent SDK `SessionStore`, the adapter that mirrors session transcripts to a developer's own backend. The entries passed to its `append` method are typed as `SessionStoreEntry`, a `{ type: string; ... }` object, and the adapter is to treat them as opaque JSON-safe values. It must persist them in order and return them from `load` in that same order. Every entry it returns must be deep-equal to the one that was appended, so removing or renaming fields is ruled out. The TypeScript signatures are:

```typescript
append(key: SessionKey, entries: SessionStoreEntry[]): Promise<void>;
load(key: SessionKey): Promise<SessionStoreEntry[] | null>;
```

Dmitri should store each entry whole and keep an explicit ordering for reads.